**Design Note: Connecting an Internal Assistant to Outside Data With MCP**

*Goal.* Our assistant, built on the Claude API, needs access to a ticket tracker and a wiki.

*Protocol.* We propose the Model Context Protocol (MCP), an open protocol that standardizes how applications supply context to large language models. It is comparable to a USB-C port for AI applications: one unified way of attaching models to different data sources and tools. With MCP, an AI system can keep consistent context across interactions and reach external resources in a standardized manner.

*Client or connector.* One option is to write our own MCP client. The other is the MCP connector, a Claude API feature that connects to MCP servers directly from the Messages API, with no client to build. The connector supports features such as tool calling. It is available in beta, and reviewers should weigh that status when approving this design.

*Retrieval.* Wiki questions follow the pattern of retrieval augmented generation (RAG), in which external documents are fetched at runtime and given to the model alongside the query. RAG does not require the model to do the fetching, so our backend could search first. The model can also retrieve for itself through tool use and a retrieval function. We leave this choice open.

*Responsiveness.* Employees will chat with the assistant interactively, a setting where low latency is crucial. Latency is the time between sending a prompt and getting the output back. Model size, hardware capabilities, network conditions and the complexity of both prompt and response can all influence it, so we will measure it in the prototype.